At a trade show, the founder of a landscaping-quote drafting tool lets a visitor scan a code to hook up his company's account. The visitor gets turned away, taps back to the app, and sees an error screen. The founder searches the settings for a switch that opens sign-ups to everyone.

No such switch exists before launch. The tool is a Linked billing app (beta on the Claude API), and until it is live, its **Who can link** setting reads **Test users only** and can't be changed. The approval page refuses anyone missing from the app's **Test users** list, and if that person returns to the app, the app receives `access_denied`. The founder can add the visitor's Claude account email as a test user, or wait until the app is live. Meanwhile, the app should handle `access_denied` with a clear message.